Curiosity started it: the maker of a birdsong-identification app, whose species notes are written through the Claude Messages API, wondered whether a person at Anthropic had ever looked at one of those exchanges. His own server logs could not answer that, because they only show what his code sent and received.

The Claude Platform feature for this question is Access Transparency. It produces an audit record of human access to an organization's data by Anthropic personnel, and it delivers those records as events through the Compliance API. Each human view of covered prompt and response content is written to the Compliance API Activity Feed.

Access Transparency is available only to eligible customers. To learn whether his organization qualifies, he reads his contract terms or contacts his Anthropic account representative.